**Q: How do I record my hours with Bonsai in Claude, and can I tell what I haven't charged for yet?**

Use the Bonsai plugin's time tracking feature. After connecting Bonsai to Claude, you can log hours to either a project or a task by asking. The example in Bonsai's Claude marketplace listing is "Log 2 hours on the Acme project." The feature also shows which time is still unbilled, meaning hours you have recorded but not yet charged to the client. Bonsai states the benefit this way: "Every billable hour is recorded, so none go unpaid."